To keep terminals quiet, a platform engineer once wrapped the team's SSH client in a script that sends error output to a log file. Now password sign-ins from Claude Desktop fail with "Claude's SSH sign-in helper isn't working on this computer". The helper is the program that shows the OpenSSH client's prompts, and **View details** reports this on the `What failed:` line:

```text
it cannot reach Claude because ssh's stderr is redirected, for example by a wrapper script
```

The redirection is the cause. The engineer changes the program that the `sshClientPath` setting names, or the first `ssh` on the user's `PATH`, so that it leaves standard error untouched. For this team, that means removing the part of the wrapper script that diverts the error output.